cURL and the `ant` CLI are the fallback for configuring dynamic workflows in Claude Managed Agents (beta) when the SDK can't be used with proper types. That happens when upgrading is declined or when no release for the language has the types yet. The request is then built with one of those tools and carries this member, with a note left behind to upgrade later:

```json
"multiagent": {"type": "multiagent_20261001", "workflows": {"type": "enabled"}}
```

Upgrading remains the first choice (1.13.0 or later for Python). Casting the block or the `workflow_run.*` events, or silencing the type checker, is to be avoided.